"Who hands out the numbers, and where is the real copy?" asks Amara, a graduate student cataloguing Model Context Protocol (MCP) proposals for a seminar. She has started a spreadsheet that guesses at the numbering scheme.

SEP-1850, accepted on 2025-11-28, answers both questions for SEPs, the name MCP gives its proposals. Every SEP lives in the specification repository at this path:

```
seps/{NUMBER}-{slug}.md
```

The `seps/` directory is the single source of truth for all SEPs. Nobody assigns the number by hand: under this workflow it is always the number of the pull request that introduces the SEP file, which eliminates manual bookkeeping. SEP-1850 itself corresponds to PR #1850. For a SEP submitted this way, Amara can take its number, find the matching file in `seps/`, and open the pull request with that same number to see where it was introduced.